The `[verify-pinpoint]` tag in the use-case-triage skill of Anthropic's ai-governance-legal plugin (claude-for-legal repository) marks pinpoint citations from model knowledge: specific article numbers, annex references, subsection letters and paragraph numbers. According to the skill, these carry the highest fabrication risk and should always be verified against a primary source. It singles out the EU AI Act, noting that its article numbers shifted during consolidation, so every pinpoint cite to the Act should be verified against the Official Journal text.